A veterinary clinic's appointment assistant has an admin screen with a colored badge beside each Claude model it can call. The developer made only two badges, "works" and "broken," and a colleague points out that a model can still answer requests while being on its way out.

Anthropic's model lifecycle has four states, and the screen can use them directly:

- **Active:** fully supported and recommended for use.
- **Legacy:** receives no more updates and might be deprecated in the future.
- **Deprecated:** still functional but no longer recommended. Anthropic provides a recommended replacement and assigns a retirement date.
- **Retired:** no longer available, so requests fail.

With four badges, only Retired corresponds to the old "broken" label. Deprecated is the state that calls for a migration, and that badge should show the replacement model and the retirement date next to it.